An office manager named Kwame has been asked to show colleagues how to hand bigger jobs to Claude. He has a short slot in the next staff meeting and would prefer to play a demonstration than build slides from scratch.

The Claude Academy tutorial "Delegating and scheduling tasks in Claude Cowork" fits the slot. It is a video that runs 4 minutes and covers Claude Cowork, the product that lets a user delegate complete, multi-step work to Claude.

Two demonstrations make up its content. One shows how to prepare for a major call by pulling context from a calendar, Slack, email and past meeting notes. The other shows how to set up recurring tasks that run automatically on the user's preferred schedule. Kwame can find it at https://academy.claude.com/tutorials/delegating-and-scheduling-tasks-in-claude-cowork.